Shoppers on a PC-parts site ask an agent to assemble a compatible build. The agent looks up a motherboard, then memory, then a power supply, and each result should shape the next lookup. If the board takes a different memory type than expected, the developer wants Claude to reconsider before querying again.

Interleaved thinking was made for this pattern. Launched in beta on May 22, 2025, the same day as Claude Opus 4 and Claude Sonnet 4, it enabled Claude to think in between tool calls. The feature was switched on with a beta header value:

```
interleaved-thinking-2025-05-14
```

With that beta header on its requests, the parts agent could reason about the motherboard result before calling the memory lookup. The date inside the header, 2025-05-14, differs from the launch date and must be copied exactly.